**Handling an empty `status.reason` in a Safety Case parser**

*Q: My parser marks any closed case with `"reason": null` as "missed, never answered" on our dashboard. A reviewer insists that she answered one of them on time. Who's right?*

She may well be. In Enterprise Frontier Safeguards (beta), the Safety Case file that Anthropic rewrites in your Case bucket can have `status.type` set to `closed` and `status.reason` set to `null` even if Anthropic has your team's response. A `null` therefore doesn't show that the response was missed, and your dashboard should label it as unknown.

On Claude Platform, settle it by reading that Safety Case through the Safety Cases API, which always gives a reason. In the file itself, `status.reason.type` set to `responded` is the value that confirms receipt.